"Confirm Integration Surface" is the first check in the Zoom plugin's Video SDK Unity runbook, published in Anthropic's knowledge-work-plugins repository. It asks the developer to confirm that the project is a Video SDK custom session flow for Unity and not a Meeting SDK one. It also asks for verification that session events, rather than meeting semantics, drive the UI and state. The step adds that wrapper platforms require JS/native bridge synchronization checks.